**Learning what is sent and returned when Claude uses a tool**

Someone new to tool use on Claude Platform may want to see exactly what travels back and forth for one call. In Anthropic's worked case, the answer is a pair of requests, each with its own response, and every one is examined field by field. The place to find this walkthrough is the thinking example called "Reading the requests of a Messages API tool loop."